**Example schema formats in the NIH/FDA clinical trial protocol template**

The NIH/FDA clinical trial protocol template, bundled with the clinical-trial-protocol skill in Anthropic's healthcare GitHub repository, gives three example formats for Section 1.2 Schema, the overview diagram of a study. Example #1 is a flow diagram, Example #2 a process diagram and Example #3 a timeline diagram, and each is labeled "e.g., randomized controlled trial". The examples are guides and need to be customized for the protocol. Adaptations the template mentions include changing the method of assignment to study group and adding study arms or visits.